A Claude Tag audit draws on both the Claude Tag API and claude.ai. The API, a beta limited to Claude Enterprise organizations, supplies settings and the channel and workspace attachments of Bundles, which are named sets of access such as connectors and repositories. Two things must come from claude.ai: Bundle attachments to anything other than a channel or workspace, such as the organization-wide Slack defaults, and Slack Enterprise Grid workspaces that aren't set up.